A small appliance maker has a new kettle ready for a home shopping channel in Korea, yet the launch keeps slipping while paperwork waits for review and emails go unanswered. Anthropic's retail guide describes these delays at Lotte Homeshopping, a major Korean home shopping operator that must run rigorous quality assurance (QA) across thousands of products from diverse partner suppliers. Two causes slowed launches. Communication bottlenecks between QA teams and product partners delayed timelines. Time-consuming verification of test reports, documentation and regulatory compliance requirements, including KC certification for the Korean market, created friction that slowed time-to-market. Lotte Homeshopping's response, according to the guide, was a Claude-powered assistant called Moni for partner support.